Before money goes into a first full run of a Claude API eval, and before the opening round of a hillclimb (repeated tuning against the eval's scores), the suite deserves one more check. An earlier check does not remove the need: a new eval built to the checklist and an existing eval already verified both get another pass. That extra pass is a rerun of the eval health audit.